Tasks appear twice among the finalized proposals of the Model Context Protocol (MCP), so a search for the tasks proposal needs the right number. The earlier Specification Enhancement Proposal (SEP), a Standards Track document created on 2025-10-20, is SEP-1686 "Tasks". The later one, created on 2026-04-27 under the Extensions Track type, is SEP-2663 "Tasks Extension". Both hold Final status.